# Qt and GTK Compared for Zoom Video SDK Apps on Linux

The Zoom Video SDK for Linux is a C++ library for video sessions, raw media capture and related features. When an application built on it needs a graphical interface, the Linux guide in the partner-built Zoom plugin (in the anthropics/knowledge-work-plugins repository) sets two GUI frameworks side by side: Qt and GTK.

| Aspect | Qt | GTK |
|---|---|---|
| Platforms | Windows, Mac and Linux | Linux-focused |
| Drawing video | QPainter + QImage | SDL2 + Cairo |
| Threading model | Qt signals/slots | Glib main loop |
| Modern C++ | Better support | Good support |
| Performance | Slightly better | Good |
| Learning curve | Moderate | Moderate |

The first three rows describe how the frameworks differ in design. The last three rows are the guide's own ratings. In those ratings Qt leads on modern C++ support and has a slight performance edge, while GTK is still rated "good" on both counts. Neither framework is rated easier to learn than the other.

Qt also appears in the runtime setup. If the app uses the Qt bundled with the SDK, five Qt5 libraries need unversioned symlinks inside `lib/zoom_video_sdk`. Each link points a name ending in `.so` at the file ending in `.so.5`:

```bash
cd lib/zoom_video_sdk
ln -sf libQt5Core.so.5 libQt5Core.so
ln -sf libQt5Gui.so.5 libQt5Gui.so
ln -sf libQt5Network.so.5 libQt5Network.so
ln -sf libQt5Qml.so.5 libQt5Qml.so
ln -sf libQt5Quick.so.5 libQt5Quick.so
```

The five libraries are the Core, Gui, Network, Qml and Quick modules of Qt5.